The claude-for-legal written-consent skill, part of Anthropic's corporate-legal plugin, explains why it halts when it has no prior consent to match. Its message to the user says a board consent drafted without the house format "will need more correction than it saves". Resolution language, recital depth, authorisation boilerplate and signature-block conventions all carry house-specific choices, it says, and a reviewer would rewrite them from scratch. The skill describes drafts attempted without precedent as "the highest-rework-to-value output this skill can produce" and states that the hard stop is intentional.